**Briefing: the Neon plugin in the Claude plugin marketplace**

Neon is a plugin listed in the Claude plugin marketplace, at claude.com/marketplace/plugins/neon. Its purpose, as its listing states it, is to let users manage their Neon backend. The listing names two means of doing that: the Neon agent skills and the Neon MCP Server.

*Scope.* According to the listing, the plugin covers seven Neon backend services:

1. Lakebase Postgres
2. Managed Better Auth
3. Realtime
4. Object Storage
5. Functions
6. The Data API
7. AI Gateway

*Components.* The listing describes the plugin twice, at two levels of detail. The headline description speaks of "the Neon agent skills" in the plural and attaches the seven services above to the broad task of managing a backend. The second description is narrower. It names one skill, `neon-postgres`, and pairs it with the Neon MCP Server for the task of managing Neon projects and databases. In the listing's words: "Manage your Neon projects and databases with the neon-postgres agent skill and the Neon MCP Server."

The Neon MCP Server is the component that the two descriptions share. It appears alongside the agent skills when the subject is the Neon backend as a whole, and alongside `neon-postgres` when the subject is projects and databases.